**Host key check for Claude Desktop SSH connections**

A host key proves which machine you're connecting to. When Claude Desktop or `ssh` shows a new one, compare the displayed fingerprint with the machine's own fingerprint. The dialog or message names the machine, which can be a jump host. When the fingerprints match, select **Trust and connect** or **Trust new key** in Desktop, or answer `yes` in the terminal. When they differ, or you can't check them, don't connect: something may be intercepting the connection.